**Once EFS is enabled on Agent Platform, all our Claude traffic is covered, including the nightly batch prediction jobs, correct?**

Not correct on either count. Enterprise Frontier Safeguards (EFS), in beta on Google Cloud's Agent Platform, has a limited scope: it covers only the endpoints and models listed in the setup guide from your Anthropic account team. An endpoint or model missing from that list is outside EFS. Batch prediction is excluded outright, so your nightly jobs are not covered. Compare the endpoints and Claude models that your application calls with the guide's list to see which parts of your traffic EFS applies to.